A teammate shared a handy Claude Code skill with Gareth, a QA tester on a Windows PC. When he invokes it, nothing runs, and this message appears with the skill's name filled in:

```text
Skill <name> requires bash (`shell: bash` in frontmatter) but Git Bash was not found
```

The skill injects dynamic context, meaning that it runs shell commands to gather context. Its frontmatter, the settings block in the skill file, demands bash, and Gareth's machine doesn't have it. Claude Code raises the error before the command runs at all.

He has two fixes to choose from. He can install Git for Windows and leave the skill as it is. Or he can edit the skill's frontmatter, replacing `shell: bash` with this line:

```yaml
shell: powershell
```

After either change, he invokes the skill again.